**Q: I've built Webflow sites for years and rely heavily on components and variables. Am I right that the Webflow plugin for Claude can work with those, and not only with whole pages?**

Yes. For design and building, the Webflow plugin for Claude does three things: it creates responsive pages, builds reusable components and manages variables. Variables here are the values that hold a site's colors, fonts and spacing. You could therefore ask in plain language for a responsive page, for a component to reuse across the site, or for a change to a spacing variable. The agent makes the change in your actual site through Webflow MCP, working from the design system already in place.